Anthropic's outreach-composer skill, in the Small Business plugin, instructs Claude to learn how the business owner writes before it drafts any outreach. Claude first reads the shared voice profile. If the profile is empty, it asks: "Before I write anything, I want to sound like you. Can I read your last 20 sent emails to customers? Or paste me three you were happy with." The skill's reasoning is that the first draft is where trust is won or lost, and that a generically competent email confirms the owner's fear that the output will sound like a bot.